**Q: How do I kill the "while you were away" recap in Claude Code? Permanently, and also just for one session.**

For a lasting change, turn off **Session recap** in `/config`, or set `awaySummaryEnabled` to `false` in any Claude Code settings file:

```json
{
  "awaySummaryEnabled": false
}
```

That stops the one-line recap that appears when you return to the terminal after a few minutes away. For a single session, use `CLAUDE_CODE_ENABLE_AWAY_SUMMARY`. It takes precedence over the `awaySummaryEnabled` key for that session and works in either direction, so it can suppress the recap when the key leaves it on, or enable the recap when the key is `false`. Non-interactive mode never shows the recap.